**Archive Agent with curl on the Claude API**

Archive Agent, a beta endpoint of the Claude API, archives a Managed Agents agent with a POST that has no request body. The curl example declares the empty body with `Content-Length: 0` and passes the API key as a bearer token in the `Authorization` header. `$AGENT_ID` holds the identifier of the agent.

```bash
curl https://api.anthropic.com/v1/agents/$AGENT_ID/archive \
    -X POST \
    -H 'Content-Length: 0' \
    -H 'anthropic-version: 2026-10-21' \
    -H 'anthropic-beta: managed-agents-2026-04-01' \
    -H "Authorization: Bearer $ANTHROPIC_API_KEY"
```